A desktop engineer at an architecture studio already set up Microsoft sign-in to Foundry for Claude Desktop. Now she is rolling out the Claude Office add-in without a shared key and hopes she can avoid registering a second app.

She can reuse the one she has. For keyless Foundry, the manifest built by the `claude-for-msft-365-install` plugin uses `entra_scope=https://cognitiveservices.azure.com/.default`. The add-in signs each user in through Nested App Authentication against the organization's Entra app. That per-user delegated flow pairs with the app's Azure Cognitive Services `user_impersonation` permission, and the audience of that permission is `https://cognitiveservices.azure.com`. Claude Desktop's Foundry sign-in uses this same scope, so an Entra app already registered for Claude Desktop works unchanged. She supplies its GUID as `graph_client_id`.